**Q: If we pick Opus, Sonnet or Haiku over Claude Mythos 5 to save money, do we lose context size? What else differs?**

Claude Opus 5.6, Claude Sonnet 5.6 and Claude Haiku 5.5 keep the 1M-token context and 128K maximum output of Claude Mythos 5. Other specifications differ:

| Model | Input / output per million tokens | Thinking | Knowledge cutoff |
| :-- | :-- | :-- | :-- |
| Claude Opus 5.6 | $4 / $20 | Adaptive, always on | October 2026 |
| Claude Sonnet 5.6 | $2 / $10 | Adaptive, always on | October 2026 |
| Claude Haiku 5.5 | From $0.10 / $0.50 | Adaptive | June 2026 |

Adaptive thinking lets the model choose how much to think, steered by the effort parameter. On the Claude API, these three default to `medium` effort, whereas Claude Mythos 5 defaults to `high`.